**Am I right that project-artifact stores its settings locally, and what my team looks at is a separate copy?**

Yes. Anthropic's project-artifact plugin for Claude Code keeps its per-project state in the plugin's data directory on your machine. That state consists of the project's config and the latest render of the status page. The copy intended for other people is the published artifact, meaning the page that the plugin puts on claude.ai with Claude Code's `Artifact` tool and that you can share with teammates.